**Q: System cards are only lists of safety evals, right? I'm after the decisions Anthropic made about deploying Claude Opus 5.5, so I figured I'd skip it.**

Skipping it would cost you exactly what you came for. The Claude Opus 5.5 system card has two subjects. Safety evaluations are one, and deployment decisions for the model are the other. Both are in the same document, so a reader interested in how Claude Opus 5.5 was evaluated for safety and a reader interested in what was decided about deploying it go to the same address: https://www.anthropic.com/claude-opus-5-5-system-card. Note that it is hosted on www.anthropic.com.